Proving that an edit actually shortened a Claude API application's response time requires timing live calls, and those calls appear on the bill. For that reason the likely cost is calculated and put to the user ahead of any timed run. A user who says nothing, or says no, is charged nothing, and the analysis proceeds from estimates instead. This up-front yes to a stated cost is the approval for the first billed run.